Decoding the token file from a crossword publisher's clue-checking pod on Amazon EKS, a developer wants to know where each field comes from. For Claude API Workload Identity Federation (WIF), which exchanges this token for Anthropic access, the file holds a JSON Web Token signed by the cluster's OIDC issuer:

```json
{
  "iss": "https://oidc.eks.us-west-2.amazonaws.com/id/6FA42E7BFDE8549CB...",
  "sub": "system:serviceaccount:inference:inference-worker",
  "aud": ["https://api.anthropic.com"],
  "kubernetes.io": {
    "namespace": "inference",
    "serviceaccount": { "name": "inference-worker", "uid": "..." }
  },
  "exp": 1775524120,
  "iat": 1775523520,
  "jti": "..."
}
```

The `sub` claim names the Kubernetes service account in the pattern `system:serviceaccount:<namespace>:<service-account-name>`. The `aud` value is set by the `serviceAccountToken` projection in the Pod spec. Under `kubernetes.io` are the namespace and the service account's `name` and `uid`. The remaining claims are `iss`, `exp`, `iat` and `jti`. The Anthropic federation rule matches on `sub` and the audience.